**Sizing a silent frame for a Zoom RTMS recording**

Silence inserted into a Zoom audio recording is sized from three numbers: 16000 samples per second (`SAMPLE_RATE`), 2 bytes per 16-bit sample (`BYTES_PER_SAMPLE`), and 20 milliseconds per frame (`MS_PER_FRAME`). Multiplying the sample rate by the duration in milliseconds and dividing by 1000 gives the sample count; multiplying that by the bytes per sample gives the size handed to `Buffer.alloc`, whose result serves as the silence. The gap-filling recorder in the RTMS skill of the partner-built Zoom plugin wraps this calculation in a function named `generateSilentFrame(durationMs)`.

```javascript
const samples = SAMPLE_RATE * durationMs / 1000;
return Buffer.alloc(samples * BYTES_PER_SAMPLE);
```